Nothing personal is to enter a corporate practice profile unless the user types it or approves it. Gaps are not filled from ambient context, earlier sessions, user memory, unrelated chats, personal Claude history or the CLAUDE.md in the home directory. Even a company name that came up earlier in the same conversation calls for a question before it is used. These limits on setup inputs are instructions to Claude in the `cold-start-interview` skill of corporate-legal, a plugin in Anthropic's claude-for-legal repository.